When a demand letter arrives at the company, in-house counsel using Anthropic's Litigation Counsel Plugin (litigation-legal, in the GitHub repository anthropics/claude-for-legal) can get a written triage of it and, optionally, a draft response. The triage is a file called `triage.md` that analyzes scope, merit, options and recommendation, and an attorney is expected to review whatever the plugin drafts. The command that produces these outputs for a received demand letter is:

```
/litigation-legal:demand-received [path]
```